An MCP client is the component that connects an application's server to MCP servers. MCP stands for Model Context Protocol, and an MCP server is the party that provides tools, such as tools for working with GitHub. The client serves as the communication bridge between the two sides and is the application's access point to all the tools that an MCP server offers.